Pilot first, evaluate the results, then scale: that is the sequence suggested for teams adopting an office agent such as Claude Cowork. The reasoning is that high-volume, information-dense, process-driven work exists in every function of a company, and such work is what these agents handle well. Both the claim and the recommended sequence come from Anthropic, in its guide "Deploying Claude across your organization."